**Linked billing draws on the billed organization's account**

Under Linked billing (a beta part of Claude Platform OAuth), payment for a Claude API request comes from whichever organization is billed. The direction can run either way:

* Your app bills a customer: the customer's organization pays.
* Another company's app bills you: your organization pays.

Credit that was bought in the Claude Console for the billed organization can cover these requests. Where that organization has invoiced billing, the requests are invoiced to it. Not all credit qualifies, since some promotional credits from Anthropic are excluded.